If a Python script that lists Claude Files API uploads shows fewer files than expected, check what it loops over. The SDK auto-paginates across all pages when the list result is iterated directly. Looping over the result's `.data` attribute gives just page one and misses the files after it. This applies to `client.files`, which needs SDK 0.124.0 or later and no beta header, for an API that is absent from Amazon Bedrock and Google Vertex AI.

```python
import anthropic

client = anthropic.Anthropic()

for f in client.files.list().data:  # stops after the first page
    print(f.filename)

for f in client.files.list():       # every page
    print(f.filename)
```